`client_secret`, inside `auth.refresh.token_endpoint_auth`, replaces the stored OAuth client secret of an MCP (Model Context Protocol) OAuth vault credential through the Claude API's beta Update a Credential endpoint. The credential must already use `client_secret_basic` (HTTP Basic) or `client_secret_post` (POST body) authentication at its token endpoint. Its current `token_endpoint_auth` type stays, even when the `type` sent alongside the secret is the other one. For a credential on `client_secret_post`, this body changes the secret and leaves the type as `client_secret_post`:

```json
{"auth": {"type": "mcp_oauth", "refresh": {"token_endpoint_auth": {"type": "client_secret_basic", "client_secret": "NEW_SECRET"}}}}
```